**Is going from v1 to v2 of the Anthropic Go SDK a breaking upgrade?**

*We're still on 1.84.0 of anthropic-sdk-go. What made the jump to 2.0.0 a major release?*

Yes, it was a breaking release. Version 2.0.0 of the Anthropic Go SDK came out on 2026-10-21 and added support for the new API version 2026-10-21, and that addition was the one item listed under its breaking changes. Your 1.84.0 shipped a day earlier, on 2026-10-20, so it predates that support.

The 2.0.0 release also extended the method that lists spend limits in two ways: it gained a `workspace_id` filter, and it gained the `usage_tier` scope type.